A surf-forecast app has a Python function that returns a plain sentence about wave height, and the developer wants to hand that sentence to the agent that asked for it. His first attempt sets `"content"` to the bare string. Claude Managed Agents expects two levels of wrapping. The `content` of a `user.custom_tool_result` event, the event that carries a custom tool's output back to the session, is a list of content blocks, so the sentence goes inside a block with `"type": "text"`. The event then goes inside the `events` list passed to `client.beta.sessions.events.send`.

```python
client.beta.sessions.events.send(
    session_id=session.id,
    events=[
        {
            "type": "user.custom_tool_result",
            "custom_tool_use_id": "sevt_abc123",
            "content": [{"type": "text", "text": "Waves are chest high and clean."}],
        }
    ],
)
```

In real code, replace `sevt_abc123` with the `id` of the `agent.custom_tool_use` event being answered.